**Q: This one has me puzzled. The Models API says my Claude model supports web search, yet my requests that use it fail. Is the flag wrong?**

The flag can be correct while the request still fails. `server_tools.web_search.supported`, found in the model's `capabilities` object, reports that the model accepts at least one version of the web search tool. Your organization's settings can still cause a request that uses a supported tool to fail. An administrator can disable web search, for example.

Ask your administrator whether web search has been turned off. The caveat about organization settings applies to both tools that `server_tools` covers, web search and code execution.